# Troubleshooting: the Environment field on a Claude Tag channel rule

A Claude Tag channel rule attaches bundles to Slack channels by name pattern and can also select a self-hosted environment for new sessions in those channels. These entries cover the cases where that selection is unavailable, vanishes, or stops working.

**Symptom: you can't choose an environment on the rule.**
Only an Owner of the Claude organization can make the choice. If you are an Owner, check three requirements:

- The rule has at least one bundle.
- The environment is self-hosted and open to every member of the organization.
- The pattern has at least one character that isn't a wildcard. A pattern made only of `*` or `?` doesn't qualify. If the goal is to cover every channel that no rule or setting of its own covers, set the environment on the workspace or on the **Slack** page instead.

**Symptom: the rule had an environment and now has none.**
Someone may have removed the rule's last bundle. Doing so from any page also removes the environment, and deleting the rule removes it as well. Make sure that the rule has a bundle, then choose the environment again. When you next replace a bundle, add the new one before you remove the old one, so that the rule is never empty.

**Symptom: new sessions won't start, and the rule's page shows a warning.**
The rule's environment was deleted or limited to some members after it was chosen. Every channel that uses it is unable to start new sessions. On the rule's page, which you open from the **Channels** tab at `claude.ai/admin-settings/claude-tag`, choose a different environment or **Inherit**.